Each request in a Claude Batch API batch can specify its own `inference_geo`, the parameter that selects where model inference runs. One request may carry `"us"` for US-based infrastructure while another in the same batch carries `"global"` for any available geography. The parameter is supported on Claude 4.6 and later models, and a workspace's `allowed_inference_geos` setting restricts which values its requests can use.